**New to Managed Agents here. My Java loop receives events from the session stream, but they all look like the same type. How do I tell a message from a tool call or a status change?**

Each event from `client.beta().sessions().events().streamStreaming(session.id())` in the Anthropic Java SDK has boolean checks for its kind: `isAgentMessage()`, `isAgentToolUse()`, `isAgentMcpToolUse()`, `isSessionStatusIdle()`, `isSessionError()` and `isSessionStatusTerminated()`. Once a check passes, an accessor such as `asAgentMessage()`, `asAgentToolUse()`, `asAgentMcpToolUse()` or `asSessionStatusIdle()` hands back the typed event with its own fields.

```java
if (event.isAgentToolUse()) {
    System.out.println("Tool: " + event.asAgentToolUse().name());
} else if (event.isSessionStatusIdle()) {
    if (!event.asSessionStatusIdle().stopReason().isRequiresAction()) break;
} else if (event.isSessionStatusTerminated()) {
    break;
}
```

That chain belongs inside `for (var event : stream)`, a form available in Java SDK 3.3.0 and later.